Two sisters each own a shop, and they compare their month-end spreadsheets over dinner. Priya's file has four tabs, Anjali's has three, and Anjali asks whether something went missing from hers.

Both files can be complete. In the month-end-prep skill of Anthropic's small-business plugin, the xlsx workbook in the close packet (the set of files that covers a month's books) has three standard sheets. P&L is the profit and loss statement for the month. Reconciliation compares ledger deposits with payment processor settlements. Action Items lists any flags still open. A fourth sheet, Payroll, is added only when a payroll connector is connected, meaning a payroll tool is linked to Claude. If Priya has a payroll connector and Anjali does not, four sheets and three sheets are exactly what the skill's Close Packet Format Reference calls for.